**Getting images out of a PDF quickly**

Previews call for low resolution and final output calls for high resolution, according to the image extraction advice in "PDF Processing Advanced Reference", the pdf skill reference of the research agent in Anthropic's claude-agent-sdk-demos repository. The advice also compares two routes to the images. Rendering the pages is the slower one, and the reference describes the alternative, `pdfimages`, as much faster.